"We used 10,000 tokens of reasoning, so which label equals that?" The question comes up in review of a genealogy research assistant that runs on Claude Opus 4.6 and is leaving extended thinking, the deprecated mode where `budget_tokens` sets the depth.

The old number shouldn't be translated at all. Adaptive thinking on the Claude API controls depth with a level in `output_config.effort`, and choosing it takes two steps. First, the team looks up the effort level recommended for its model and starts there. Second, it runs its own evaluations, such as a set of family-tree puzzles with known answers, at several levels and compares the outcomes.

Whichever level performs best on those tests goes into the request beside `thinking={"type": "adaptive"}`. If that turns out to be `"high"`, the Python SDK argument reads `output_config={"effort": "high"}`.